Ingrid, a site reliability lead, assumes that her automation can do anything in her company's Anthropic organization because its token has a scope with "admin" in the name. She also goes looking for the place where that scope gets handed out.

The scope is `org:admin`, and it does not override roles. A token with `org:admin` scope can do only what the roles of the service account allow. A service account is the named non-human identity that workload identity federation rules target. In the Claude API, its org-level role is the `organization_role` field, either `developer` or `admin`, and `POST /v1/organizations/service_accounts` defaults it to `developer`.

So Ingrid should check the account's role before expecting an action to succeed. As for her second question, the federation rules that grant `org:admin` are managed in the Console.